# Code Review: Setup Cell for a Context Engineering Prototype (Python SDK)

**Change:** a notebook based on the Claude Cookbook "Context engineering: memory, compaction, and tool clearing" (published March 20, 2026).

```python
import os
from pathlib import Path
import anthropic
from dotenv import load_dotenv

load_dotenv()
if not os.environ.get("ANTHROPIC_API_KEY"):
    raise ValueError("ANTHROPIC_API_KEY not set. Add it to a .env file or export it.")

CORPUS_PATH = Path("research_corpus.py")
assert CORPUS_PATH.exists()

client = anthropic.Anthropic()
MODEL = "claude-sonnet-4-6"
```

**Comment 1, key check.** This is correct. `ANTHROPIC_API_KEY` may come from the environment or from a `.env` file, and the check covers both.

**Comment 2, corpus assertion.** `research_corpus.py` has to be alongside the notebook. Add an assertion message, and tell people running from the cookbooks repo to use `tool_use/context_engineering` as the working directory.

**Comment 3, versions.** Record that Python 3.11+ is required, with `anthropic`, `python-dotenv` and `matplotlib` installed. The published run used anthropic SDK 0.84.0 with the model shown above.

**Comment 4, test workload.** Keep the research agent as the test case. It reads a corpus, takes notes and extends its findings across sessions, so it meets three distinct problems. Bulky document reads suit tool-result clearing, which drops old re-fetchable results. Lengthy analytical conversations suit compaction, which summarizes the window. Knowledge that must outlast a session suits memory, which means notes in persistent external storage.

**Comment 5, planned orchestration layer.** The description proposes writing all three strategies from scratch. Anthropic's API already implements them as server-side compaction, the memory tool and context editing, which includes tool-result clearing. Start with those, since they can be adopted without building orchestration infrastructure.